**A file watcher fires while Claude is editing code**

An IDE plugin's file watcher sees that a source file was rewritten outside the chat, and the agent on Claude Opus 5.6 should take that as established fact from the operator. The same need arises when the user turns auto-approve on or off, when the tool set shifts, or when the tokens left fall below a chosen limit. In each case the application can append a short notice to `messages` with the `"system"` role, which the Messages API calls a mid-conversation system message.